**`addMessage`, `NewUserMessage`, and other helpers untouched by the `MessageParam` split (Claude API)**

`addMessage` in the Java SDK v3 still accepts a `Message` or a `MessageParam`, even though `MessageParam` became a union with one type per role in the SDK versions for API version `2026-10-21`. Also unchanged in Java are `Message.toParam()` and the `String` forms of `addUserMessage`, `addAssistantMessage`, and `addSystemMessage`. The Go SDK v2 has a similar stable set: `NewUserMessage`, `NewAssistantMessage`, `NewBetaUserMessage`, and the `ToParam` methods on `Message` and `BetaMessage`. Calls to any of these need no edit for the split.